"Fanning out" describes what a workflow does when it runs many agents at the same time. A workflow, in Claude Managed Agents (beta), is a program that an agent writes to run other agents and combine their results. In one example, three agents read contracts in parallel during the first phase, a named stage of the run. Those agents work in session threads, which the server creates as the workflow needs them.